**Default delivery format in outreach-composer**

Outreach-composer, a skill in Anthropic's small-business plugin, has Claude check the owner's stored `Output preference` in the `## Business context` block before delivering a drafted outreach sequence, and never default to a markdown file. The rule comes from a shared style guide, `shared/artifact-style.md`. The default is a visual artifact: an HTML page in the house style, with one card per prospect or sequence and each message in a copy block. When the stored preference is "best for skill," Claude also uses the visual artifact, since the copy blocks are the point.